**Following a response home through an MCP tunnel**

Request paths are usually told from the sender's side. This walkthrough of an MCP tunnel on Claude Platform (research preview) starts at the far end, at the moment a documentation-search MCP server has its answer ready, and follows the response back. A response takes the request's path in reverse, so each stop also shows what happened on the way in.

**Stop 1: the upstream MCP server.** An upstream is an MCP server in your private network, exposed as one subdomain under your tunnel domain. It received the request because the hostname matched its subdomain.

**Stop 2: the proxy.** Anthropic's routing component made that hostname match, and it also validates that upstream IPs fall within an allowed range. Inner TLS, the second handshake between Anthropic's back end and the proxy inside the tunnel's plaintext WebSocket stream, terminates here. On the way in, this was the first point in your network where the payload was readable.

**Stop 3: cloudflared.** The connector delivered the request to the proxy at `localhost:8080`. It sees ciphertext only. It is also the last of the three components inside your network, after the upstream and the proxy.

**Stop 4: the tunnel edge.** The response leaves over the connection that cloudflared opened outbound on port 7844 before any request arrived, and that connection has stayed open. The edge sits on the Cloudflare network. It cannot read the payload either, because the private key for the proxy's server certificate is held only by you.

**Stop 5: the Anthropic back end.** The request began here, sent to the edge over outer mTLS, and this is the other endpoint of inner TLS.